# Ticketing Scopes for Zoom Events

An OAuth scope is a named permission that an app requests in order to call a set of APIs. The partner-built Zoom plugin in Anthropic's GitHub repository anthropics/knowledge-work-plugins catalogs Zoom's classic scopes in `skills/oauth/references/classic-scopes.md`. That file draws on https://developers.zoom.us/docs/integrations/oauth-scopes/ and pairs every scope with a short description and a list of associated APIs.

Zoom Events ticketing is spread over two scope families in that catalog, one for ticket types and one for tickets.

**Ticket types.** The scope `zoom_events_ticket_types:write:admin` is described as "View and manage event ticket types". Five APIs belong to it: Create an event ticket type, Update ticket type for an event, Delete a ticket type, Update registration questions for an event, and Update registration questions for ticket type.

**Reading tickets.** Two scopes retrieve tickets. `zoom_events_tickets:read` carries the description "View event tickets and event ticket details", and `zoom_events_tickets:read:admin` carries "View event tickets information". Although the wording differs, each is associated with the same pair of APIs, Get a ticket and List tickets.

**Changing tickets.** The write side also has two scopes. `zoom_events_tickets:write` is labeled "Create event tickets", yet its list goes further than creation: Create tickets, Update ticket and Delete a ticket. `zoom_events_tickets:write:admin`, labeled "View and manage event tickets information", lists those same three APIs.

The descriptions and the API lists do not always line up word for word. The admin write scope for tickets has "View" in its label, but Get a ticket and List tickets appear under the read scopes and not under it.